**What metric tells me whether a call cap or `max_tokens` backstop is earning its keep?**

The worst case. `max_tokens`, a cap on calls per task and a task timeout are stops: limits enforced from outside the model by the Claude API or by your code. A stop should sit above what healthy tasks need, and one set there rarely moves p50 (the median) or p90 (the time 90% of tasks finish within). Flat numbers at those percentiles are therefore expected and don't show that the stop failed. Compare your slowest Claude tasks before and after the change. Keep the eval in view as well, since each stop that fires costs an answer.